**GitHub's irreversible actions in Auto mode**

GitHub's irreversible actions get special handling in Claude Desktop on 3P (third-party deployments), version 19.39161.1 or later, when a task runs in Auto mode, the mode in which a safety classifier reviews Claude's calls. Ordinarily, some of a built-in server's irreversible actions need an `"allow"` under the tool's exact name in the server's `toolPolicy` to run without a prompt. In an Auto mode task, GitHub's actions don't need that entry. The safety classifier decides on them, and the user sees no prompt.